How long does the `sk-ant-oat01-...` access token last after an Azure workload exchanges its Microsoft Entra token with Anthropic? The answer is configured on Anthropic's side of Workload Identity Federation and concerns only the token used for Claude API calls, leaving the Entra token's lifetime untouched. Refreshing is the Anthropic SDK's job. The number itself, such as `600`, lives on the federation rule in the field `token_lifetime_seconds`.